To inspect a requested model change while it is still pending, a TypeScript Agent SDK application uses the `PreModelSwitch` hook, which runs before the switch takes effect. The callback gets `from_model` and `to_model`, plus `requested_model`, which may be `null`. The request's `source` is limited to `"command"`, `"picker"` or `"sdk"`; the values `"auto"` and `"resume"` occur only on the `PostModelSwitch` input. These fields belong to `PreModelSwitchHookInput`.

```typescript
function logPendingSwitch(input: HookInput) {
  if (input.hook_event_name !== "PreModelSwitch") return;
  console.log(`${input.from_model} -> ${input.to_model}`, input.source);
  if (input.requested_model !== null) console.log(input.requested_model);
}
```